**The server forgets spend that your code edits out**

An agent harness that trims or rewrites its own message history removes the record of earlier work, and the Claude API cannot recall how much task budget that work consumed. Left alone, the countdown resets to `total`. To pick up where the loop stopped, the client supplies the leftover amount on its next request. The field for that is `remaining`, an optional member of `task_budget` in `output_config`. The feature is in beta and needs the `task-budgets-2026-03-13` header.